The setup wizard has just left two XML files on Kwame's desktop, and the school district administrator needs to get Claude into staff copies of Office, including mail. The district connects through Vertex AI.

Those files are the manifests for the Claude for Microsoft 365 add-in, and they are deployed from the Microsoft 365 Admin Center:

1. Go to Settings, Integrated apps, Upload custom apps.
2. Select "Office Add-in" as the app type and upload `manifest.xml`, which covers Excel, PowerPoint, and Word.
3. Because Kwame is deploying Outlook, repeat the upload with `manifest-outlook.xml` as a second custom app.
4. Choose who gets the add-in, either "Entire organization" or "Specific users/groups".
5. Accept permissions and finish deployment.

An organization that skips Outlook uploads only `manifest.xml`.